**I downloaded one of our organization's own plugins through the Plugins API as a test, then looked for it in the Compliance API activity feed. Nothing showed up. Did I misconfigure something?**

The missing entry is normal. Downloads of organization-owned plugins through the Download Plugin Version Archive endpoint (`GET /v1/organizations/plugins/{plugin_id}/versions/{version}/content`, in the Plugins API for Claude Enterprise organizations) are not recorded on the Compliance API activity feed. The `claude_plugin_archive_accessed` event applies to plugins in members' personal marketplaces. Even those downloads are recorded only while activity events are captured for the plugin's organization, with no guarantee of a record.